**Q: A colleague told me that top leadership mattered a lot in NBIM's AI adoption, and that bosses actually went around asking people about their AI use. Is that accurate?**

Your colleague is right. According to Anthropic's financial services guide to building autonomous AI agents, CEO engagement proved critical at Norwegian Bank Investment Management (NBIM), the manager of Norway's sovereign wealth fund. Leadership regularly asked employees, "How have you used AI today?" The purpose of that question was to drive cultural adoption during NBIM's organization-wide deployment of Claude. It worked alongside other adoption measures that the guide lists, including mandatory 30-minute training modules and an AI ambassador network of 20 volunteers.